Finding funders, understanding a grant call, and drafting a proposal based on the organization's own material are fundraising tasks that Anthropic has built ready-made skills for. Those skills continue into the follow-up work of preparing for meetings, writing thank-yous, and producing reports. Nonprofits get them under "Manage funding" in the Claude for Nonprofits plugin.